**Q: I want my Claude Managed Agent to produce one pricing spreadsheet. Do I send it a message describing the task and then also define success criteria?**

Pick one kickoff event. A Claude Managed Agents session starts with either `user.define_outcome` or `user.message`, never both.

Your job is a single deliverable, so the default is `user.define_outcome` plus a rubric. The rubric is a list of explicit, independently gradeable criteria, and the harness iterates and grades the work until the rubric passes. Write criteria that can be checked: "a CSV with a numeric `price` column per SKU" works, while "a good report" does not.

The same default applies to other single checkable results, such as a report, a PR or a dataset.